A QA tester named Samuel has finished deploying an agent runner to Cloudflare and wants proof that a session actually reaches it and runs a tool.

The Cloudflare Worker demo in anthropics/claude-quickstarts is tested by creating a session and watching the Worker's logs. From the `cloudflare-worker` directory, Samuel reads the IDs from the lockfile and sends a first message:

```sh
lock=../webhook-demo/claude-lock.json
agent=$(jq -r '.resources["./agents/webhook-demo.md"].id' "$lock")
environment=$(jq -r '.resources["./environments/webhook-demo.yaml"].id' "$lock")
ant beta:sessions create --agent "$agent" --environment-id "$environment" \
  --initial-event '{type: user.message, content: [{type: text, text: "Write hello.txt, read it back, then grep it."}]}'
npx wrangler tail
```

`npx wrangler tail` shows the logs. A working setup prints `[webhook] polled work=...`, meaning the Worker picked up a work item, and then `[runner] dispatched tool=write ...`, meaning the session's runner executed a tool call.